**Q: Our stack is Rails, Next.js and Terraform, and we track work in GitHub Issues. Am I right that Classmethod used Claude Code with a setup like that?**

Yes. Classmethod, a cloud integrator based in Japan, said in Anthropic's customer story that "Claude Code handles GitHub ISSUES-based implementation and test descriptions." In other words, the tool took on implementation work based on GitHub Issues along with the test descriptions. The story says this supported Classmethod's full technology stack, and it names three parts of that stack: Ruby on Rails, Next.js and Terraform. Those three are given as items the stack includes, so the list is not necessarily complete.